CONTRIBUTING-skills.md, a template in Anthropic's single-agent-loop-kit repository, sets two requirements for a skill's description before the skill is ready for review:

```markdown
- [ ] The description says what it covers and when to load it, in one or two sentences.
- [ ] The description does not overlap with any existing skill. Read the others first.
```

The first item fixes the content and length of the description, and the second asks authors to check their wording against skills that are already there.